Grant a Claude Managed Agents environment only the network options its job calls for. In Anthropic's beta Terraform provider, the starting point is a cloud config with limited networking and nothing else:

```hcl
resource "anthropic_beta_environment" "build" {
  name   = "build-env"
  config = { cloud = { networking = { limited = {} } } }
}
```

If the job turns out to need package managers, add `allow_package_managers`. A need for MCP servers calls for `allow_mcp_servers`, and a need for particular hosts calls for `allowed_hosts`. Any option that the work doesn't require stays out.